At an online ticketing company, the people who handle payouts are scattered across finance, support and engineering. Anders, the Claude Enterprise administrator, wants them all on tighter connector access than their departmental colleagues, and a list of departments can't express that.

One option is the tier by risk pattern: a small number of groups (named sets of members) that cut across departments according to how sensitive the work is. It is the choice when a regulated function needs at least one control, usually connectors, governance or visibility, tighter than its parent department. Controls then attach by sensitivity rather than by department, so Anders could place all payout handlers in one group with its own role. The cost is that an everyday control that varies by department has no group shaped for it. Companies that need a risk boundary typically end up with a hybrid of department and dedicated groups.